## Troubleshooting entry: Claude Code can't confirm an MCP add or remove

**Symptom.** After `claude mcp add`, `claude mcp add-json`, or `claude mcp remove` for an MCP server in the `user` or `local` scope, Claude Code prints a message such as:

```text
MCP server "example" may not have been saved: /home/user/.claude.json could not be read to confirm the change (EACCES: permission denied, open '/home/user/.claude.json'). Run `claude mcp get example` to check, then add the server again if it is missing.
```

**Meaning.** Claude Code tried to read `~/.claude.json` back to verify the change and couldn't. The result is unknown: your change might be on disk, or it might not. The text in parentheses after `to confirm the change` names the reason, which here is `EACCES: permission denied`.

**Variant after a remove.** The wording becomes `may not have been removed`, and the message closes with `then remove the server again if it is still listed`. A reason of `the file was not found` doesn't prove that the removal worked, because the server may still be configured.

**Recovery.**

1. Check the current state:

   ```bash
   claude mcp get example
   ```

2. For a `local`-scope server, run that check from the project directory the server belongs to. Local scope is per project.
3. Repeat the same add command if the server is missing, or the same remove command if it is still listed.

**Version note.** Before Claude Code v2.1.283, all three commands reported success even when the change couldn't be confirmed, so a success message on those releases was no proof that the change had been saved.